# Troubleshooting: Domain Stuck on "Pending" During Claude SSO Setup

**Symptom.** While preparing single sign-on (SSO) for a Claude Team plan, Enterprise plan, or Claude Console organization, you published the verification TXT record, but the domain shows "Pending" instead of the green "Verified" badge.

**Rule out timing first.** Allow 10 minutes after the DNS change, and remember that worldwide propagation can take 24-48 hours. The "Refresh" button only re-checks DNS. It cannot produce Verified until the published record equals the expected value exactly.

**Cause 1: the record is at the wrong host.** Look up the domain's TXT records with a tool such as DNSChecker. A record beginning with `anthropic-domain-verification-` should appear at the root, `yourdomain.com`, and not at `www.yourdomain.com` or another subdomain. If nothing appears, the record may have been added at the wrong host, or it may not have propagated yet.

**Cause 2: the value differs.** The comparison is case-sensitive and needs the whole string, including the `anthropic-domain-verification-…=` prefix. One wrong character keeps the domain Pending.

**Cause 3: the domain was removed and re-added.** Every re-add generates a new value. A record published before the re-add no longer matches, so update DNS with the new string.

**If you no longer have the value.** The admin console does not show it again once the domain is Pending, which is why it should be saved before leaving the setup screen. The way to recover is to remove the domain and add it again, then publish the new value that this generates.

**Escalation.** When the record is correct and has propagated but the status is still Pending, contact Support.